**Rollout memo: a shared profile name that not every laptop has yet**

Our scripts for the Claude API will soon export `ANTHROPIC_PROFILE=research`. A profile is a named set of settings and login tokens that the `ant` CLI stores on disk and the Anthropic SDKs also read, so the name only works on machines where somebody has created it.

**Before the change merges,** check whether you already have the profile, and create it if you don't:

```sh
ant profile list
ant auth login --profile research
```

The login creates `research` when it is missing and shows an organization and workspace picker in the browser. Adding `--workspace-id wrkspc_01...` binds it to that workspace with no picker. Please don't try `ant profile set` for this step. That command changes config keys such as `workspace_id`, `base_url` and `organization_id` on a profile that is already there, and it never creates one.

**If you skip the setup,** the result depends on the tool that reads the variable:

| Tool | `ANTHROPIC_PROFILE` names a missing profile |
|---|---|
| Current Anthropic SDKs | Error, with no fall-through to another credential |
| TypeScript SDK before 1.0, PHP SDK before 1.0 | The profile is skipped |
| `ant` 2.17.0 and later | Error, unless `ANTHROPIC_API_KEY` or `ANTHROPIC_AUTH_TOKEN` is set |
| `ant` before 2.17.0 | The profile is skipped with no note |

The last row is the hardest to diagnose. An older `ant` doesn't try your active profile after skipping the named one. With no key, token, federation settings or platform settings in the environment, it sends the request without any credential, even on a laptop where another profile is logged in and working.